Anthropic's cybersecurity solutions page issues a call to defenders across four areas: industries, research, open source and government. It says they must act on two horizons. The near-term job is to find and fix what is exposed today. The longer-term job is to build a durable advantage that drives vulnerabilities ever closer to zero in the future.